Before shipping a new feature, a backend developer notices a risk. If an outage hits, her code might perform the same action again and again, and that action cannot be undone. Launch hasn't happened yet, and she wants the change reviewed for exactly this failure.

The Claude marketplace plugin "What If the Stress-Tester Built This" includes one skill, named `what-if-the-stress-tester-built-this`. Its description says to use it for pre-launch reviews of changes that can repeat an irreversible action during an outage. Her case meets each part of that description: the review comes before launch, the action is irreversible, and an outage could cause it to repeat. To get the skill, she adds the plugin, made by Lex from SigmaStudioz, through the "Add to Claude" link on its claude.com listing.